**I'm writing a parser for the response from uploading a new skill version to the Claude API. What comes back?**

`POST /v1/skills/{skill_id}/versions` (Create Skill Version) returns a `SkillVersion` object with six fields. The `type` is always `"skill_version"`. The `id` uniquely identifies this version, while `skill_id` holds the ID of the skill. The `created_at` field is an ISO 8601 timestamp of when the skill was created. The `description` is extracted from the uploaded SKILL.md, and `name` is the skill's immutable kebab-case slug. A 200 response has this shape:

```json
{
  "id": "id",
  "created_at": "2024-10-30T23:58:27.427722Z",
  "description": "description",
  "name": "name",
  "skill_id": "skill_01JAbcdefghijklmnopqrstuvw",
  "type": "skill_version"
}
```